Claude for M365 sends each step to the Office app and waits a limited time for it to finish. The wait is 90 seconds for a step where Claude runs code. Other steps, such as writing cells, get 5 minutes on the desktop and 2 minutes on the web. A text edit in Word gets 30 seconds. A heavy step or a heavy edit can run past its limit, and Claude then reports a timeout.